The Reference line of the portfolio-rebalance-review drift-analysis template (Anthropic's Claude for Financial Advisors plugin) takes one of seven labels: a dated IPS (investment policy statement); an assigned model; target bands the advisor supplied, with no IPS on file; an advisor-selected illustrative model, which is not a client IPS; a quoted stated tolerance captured by the meeting-intelligence tool or CRM; a stated numeric tolerance; or "no stated reference on file". Every figure below names its reference in exactly that form. The quoted tolerance from the meeting-intelligence tool or CRM is context only, and no within/outside result is computed from it.